Speeding up StoreConnect Liquid touches on cache key design, cache invalidation, and the cost of collections and pagination. Instrumenting it draws on the web Console, the debug tag, the timer tag, and drop and record introspection. Both halves of this work fall under one skill in the Claude marketplace plugin StoreConnect Agent Skills, and that skill is `storeconnect-debug-performance`.